# How to create a Claude Developer API key in the Console

Follow these steps to get a Developer API key, the secret that lets your code call Claude through the Claude API. Your role in the organization must allow key creation before you start.

1. **Sign in.** Go to the Claude Console at platform.claude.com. Create an account if you don't have one yet.
2. **Find the keys page.** Open the API keys page at `platform.claude.com/keys/api-keys`.
3. **Start a new key.** Click **Create key**. The dialog might begin by offering other ways to connect. In that case, click **Somewhere else** to continue.
4. **Name and configure the key.** Give the key a name, then fill in three settings:
   - **Expires** sets how long the key lasts. Choose carefully, because this value is fixed once the key exists.
   - **Linked account** sets who the key acts as.
   - **Scope** sets the workspace that the key works in.
5. **Copy the key right away.** The complete value appears on screen a single time. Put it in a safe place, such as a secrets manager. A lost key is handled by creating a new one.

If you get stuck at step 3 because **Create key** is absent or disabled, there are two likely causes. Your role might not include permission to create keys, or an organization admin might have switched key creation off.